Priya, a data analyst at a museum, keeps a Python script that uses an AI agent to tidy catalog records. She ran a find-and-replace on the old library's name with hyphens, updated her requirements file, and thought she was done. Her `import` lines still used the old name, because they are spelled with underscores.

The rename from the Claude Code SDK to the Claude Agent SDK changed two Python names. The installable package went from `claude-code-sdk` to `claude-agent-sdk`. The module imported in code went from `claude_code_sdk` to `claude_agent_sdk`. Priya needs both updates:

```bash
pip install claude-agent-sdk
```

```python
# Before
from claude_code_sdk import query, ClaudeCodeOptions

# After
from claude_agent_sdk import query, ClaudeAgentOptions
```

The options type was renamed as well, from `ClaudeCodeOptions` to `ClaudeAgentOptions`, so she changes that name wherever her script uses it.